**We're splitting safety work between our infra team and the driver author. What can both skip because the SDK does it?**

Only the enforcement of approvals. Five steps are recommended before you run the computer toolset (beta, Python and TypeScript Claude SDKs) against anything but a throwaway machine. The SDK applies one: gating actions that have real effects, through the `confirm` callable that you write and pass.

The other four fall to your driver and your deployment:

- Isolate the desktop in a dedicated, minimal-privilege container or VM for each session.
- Keep terminals, run dialogs, and launchers off it unless the task needs one.
- Refuse input that the desktop shouldn't honor, using `ToolError`.
- Treat everything on the screen as untrusted.

The security considerations for the computer use tool apply as well.